**The k12-teacher-skills Code of Conduct reads familiar to me. It's based on the Contributor Covenant, isn't it?**

That's right. The Code of Conduct in Anthropic's GitHub repository anthropics/k12-teacher-skills states in its attribution: "This Code of Conduct is adapted from the Contributor Covenant, version 2.1." The word it uses is "adapted," and the version it credits is 2.1. The repository's file, CODE_OF_CONDUCT.md, sets out a commitment to a welcoming environment, expected and unacceptable behavior, scope, reporting and enforcement, and it closes with that credit to Contributor Covenant version 2.1.